**We're standardizing on Claude models with preserved thinking. Do I have to check each one separately for mid-conversation system message support?**

Check the platform first. A mid-conversation system message is a `role: "system"` entry inside `messages`, used to add an operator instruction without touching the top-level system prompt. On the platforms that accept these messages, every model with preserved thinking accepts them, so no per-model check is needed within that group.

The guarantee has two limits. It covers only platforms that support the feature, and it covers only models with preserved thinking. If you later switch the conversation to a model outside the supported list, confirm support again. For a model that takes no system messages, a reminder goes in a text block in the user message.